**Biggest page size for Claude Code Analytics? Can I set `limit=5000`?**

The ceiling is 1000. In the Claude Code Analytics API (the Admin API endpoint `/v1/organizations/usage_report/claude_code`), `limit` is an optional integer that controls how many records come back on each page. Leave it out and a page holds 20 records. To minimize round trips, ask for the maximum:

```bash
curl "https://api.anthropic.com/v1/organizations/usage_report/claude_code?\
starting_at=2025-09-08&\
limit=1000" \
  -H "anthropic-version: 2026-10-21" \
  -H "x-api-key: $ANTHROPIC_ADMIN_KEY"
```

Remember that `limit` counts records, not people, and one user or API key can account for several records on the same day. When a day has more records than fit on one page, `has_more` is `true` and you request the next page.